**I use Claude Code every day and I'd love for it to add a UI to my MCP tool. How do I set it up so it knows how?**

Install the MCP Apps skills plugin, which guides a coding agent through building an MCP App, the interactive UI that an MCP server renders inside a Claude conversation. In Claude Code, run these two commands in order:

```text
/plugin marketplace add modelcontextprotocol/ext-apps
/plugin install mcp-apps@mcp-apps
```

The first command adds the marketplace and the second installs the plugin from it. Once the plugin is installed, ask your agent to "Add a UI to my MCP tool", which matches your case, or to "Create an MCP App".